**Decision guide: how should your agent reach an external system?**

These questions follow Anthropic's April 22, 2026 guidance, "Building agents that reach production systems with MCP." It weighs direct API calls, command-line interfaces (CLIs) and the Model Context Protocol (MCP) by asking whether agents and services share a common layer and how far it extends.

**Is one agent talking to one service?** A direct API call works fine here, and also for a small number of integrations that no other agent platform needs to reuse. The agent either writes HTTP-request code inside a code-execution sandbox or goes through a generic function-calling tool. Anthropic says most teams begin this way.

**Will the number of agents and services grow?** Expect the M×N integration problem: with nothing shared in between, each agent–service pairing needs its own auth handling, tool descriptions and edge cases.

**Does the agent have a filesystem and a shell?** A CLI is then a fast, lightweight option, best for quick, permissive integrations in local environments, and it works well in sandboxed containers. Its common layer is thin, and credentials follow the CLI's own mechanism, usually a file on disk.

**Must it run on mobile, web or a cloud-hosted platform with no container?** CLIs hit hard limits there. Anthropic argues that production agents tend to land on MCP because they increasingly run in the cloud, so they can scale and operate continuously, and the systems they need are cloud-hosted too, often remote and behind auth.

**Is the target system inside a private network?** MCP tunnels in Claude Managed Agents connect agents to it over an outbound-only connection. No exposed ports or public endpoints are required.